**`Anthropic::Streaming::InputJsonEvent` (Anthropic Ruby SDK)**

`Anthropic::Streaming::InputJsonEvent` is the event that a `MessageStream` in the Anthropic Ruby SDK yields whenever the API returns a JSON `content_block_delta` event. `event.partial_json` holds the delta that just arrived, and `event.snapshot` holds the JSON accumulated up to that point. In the example values, the snapshot still lacks its closing brace.

```ruby
stream.each do |event|
  case event
  when Anthropic::Streaming::InputJsonEvent
    event.partial_json  # ' there"'
    event.snapshot  # '{"message": "Hello, there"'
  end
end
```